Every deploy of a climbing gym's route-setting agent pushes `/grading_scale.md` into its persistent notes, and since the second deploy that step has failed with a `409`. The Python script calls `client.beta.memory_stores.memories.create` on a memory store, the public beta feature of Claude Managed Agents for text documents that persist across sessions.

The error, `memory_path_conflict_error`, means the store already holds a memory at the requested `path`. The `create` call does not replace it. The error's `conflicting_memory_id` gives the `mem_...` ID of the existing memory, and `memories.update` addresses memories by that ID, so the script can change the content there:

```python
client.beta.memory_stores.memories.update(
    existing_id,  # the conflicting_memory_id value
    memory_store_id=store.id,
    content="Routes are graded by hold color.",
)
```